# Worked example: a recurring auto mode notice with no gateway

A developer runs Claude Code v2.1.326 in auto mode, signed in through a cloud account. Each new session shows a notice ending in "this session isn't eligible", which means the server's classifier checks aren't reaching the session and Claude Code is sending classifier requests itself.

**Step 1: check the session.** She presses Enter to continue, then runs `/status`. The **Auto mode server** row says `Disabled`, so the session has fallen back. Had the server's checks been deciding its actions, the row would have said `Enabled`.

**Step 2: find the cause.** Her setup has no LLM gateway or proxy, yet the notice returns. That pattern points to rollout: server-side checks depend on each platform's rollout and may not have reached her platform, region, or credential. She asks her company's admin to confirm. Contacting support or sending a report with `/feedback` would also work.

**Step 3: see the usage.** Searching the session transcript turns up nothing, because individual classifier requests aren't recorded there. Her version and credential do qualify for totals: from v2.1.326, `/usage` and OpenTelemetry totals cover Claude Code's own classifier requests for credentials such as an API key, a cloud account, or an Enterprise `/login` sign-in.

She opens `/usage` in the terminal and finds the Claude Sonnet 5 row under `Usage by model`, since Claude Sonnet 5 is the classifier's default model. She reads the number with care, because that row also holds any other usage of Claude Sonnet 5.